A vice president of clinical development has one quarter to show whether AI is worth funding. She worries that moving so fast means cutting corners in regulated work.

Anthropic's Enterprise AI Transformation Guide for Life Sciences lays out a 90-day pilot roadmap that fits inside a single quarter. The guide holds that ninety days is enough to lay the foundation, prove value with real users and earn the mandate to scale, without compromising the rigor that regulated science demands.

The roadmap has three phases:

- Days 1–30, "Start and scaffold": groundwork, including the steering committee, pilot selection, metrics, guardrails and first users.
- Days 31–60, "Prove": the pilot moves into real work and evidence accumulates.
- Days 61–90, "Scale": pilot results are converted into an expansion mandate.

She can assign one phase to each month of her quarter.